Reading through a permissions table for Zoom, a junior developer notices that the same endpoint names show up twice under one heading and suspects a copy-paste error.

The repeats are deliberate entries. In the classic OAuth scope list bundled with the Zoom plugin for Claude (`classic-scopes.md` in anthropics/knowledge-work-plugins), many Zoom IQ APIs are listed once as the current version and once with a [Deprecated] mark. A scope is a named permission, and under `iq_playlist:read`, for instance, the associated APIs are:

```
- [Get a user's playlist [Deprecated]]
- [Get a user's playlist]
```

List conversations, List deals and Upload IQ file follow the same pattern under their scopes. Not every API is doubled: List scheduled meetings and Initiate and complete a multipart upload appear only once. When counting what a scope covers, she can read each pair as two versions of one API.